## Supported variations of an `x-mcp-file` argument

A file argument, the MCP tool argument through which Claude passes a user's file under the experimental `io.modelcontextprotocol/files` extension, has three working variations. An optional file is an `anyOf` of the file object and `{"type": "null"}`. Several files are an array whose `items` is the file object. A digest that the server verifies is `digest` added to the file object's `required`:

```json
"required": ["id", "mimeType", "size", "digest"]
```

In each variation, `x-mcp-file` stays on the file object itself. Other edits to the object's `properties` or `required` might keep Claude from recognizing the argument.